An investor relations specialist is benchmarking her employer against competitors. Her first attempt in Claude asked for full financial statements, all available years and a long list of companies. She found the output slow to arrive and hard to interpret.

Large data requests can slow Claude's financial analysis and produce overwhelming results, particularly with multiple companies or extended time periods. Three general guidelines control the volume:

- Keep detailed analysis to 3-5 companies per request.
- Ask for specific line items, not entire financial statements.
- Choose date ranges that match the analytical need, not all available history.

Applying them, she picks the four closest competitors, asks only for revenue and operating margin, and limits the period to the last 8 quarters. Managing scope this way lets Claude process the request efficiently and present results in a digestible format.